Compliance API session data for Claude Enterprise contains no token usage or cost figures, whether the session is local (on a user's machine) or remote (in the cloud). Those numbers are available through the Claude Enterprise Analytics API. For Cowork and Claude Code, OpenTelemetry logging also reports token usage and cost, streamed to an OTLP collector that you run.